**I manage a couple of bands and I'm curious what kinds of numbers the Viberate plugin for Claude actually gives you. Is it only play counts?**

It goes beyond play counts. According to its Claude marketplace listing, the Viberate music data plugin provides five kinds of information: real streaming numbers, social metrics, playlist placements, audience geography and chart rankings. The listing says this data covers millions of artists and tracks. Streaming figures are therefore one category of five, next to figures from social platforms, the playlists where music has been placed, where an audience is located, and positions on charts. These descriptions are the listing's own claims about the plugin.